**Q: Once a Claude Cowork workflow is set up, it can be left to run without further tuning, can't it?**

Nicole Judson, Influencer Marketing Manager at Miro, warned against that assumption. When Anthropic asked her about the right starting point for teams new to Cowork, she said the pitfall to avoid is thinking you can "set it and forget it." Her reason was that the output is only as good as the context it is given, and getting that context right takes some iteration. In her Influencer Content Reviewer, drafts were checked alongside an event brief covering what creators should say, product references, naming conventions and what was off-limits before the announcement.